**The error "Server script must be a .js, .py or .jar file"**

An `IllegalArgumentException` reading "Server script must be a .js, .py or .jar file" means that the Kotlin chatbot from the Model Context Protocol (MCP) tutorial "Build an MCP client" received a server path with an unsupported extension. Only three are recognized: `.jar` is started by `java -jar`, `.js` by `node`, and `.py` by `python3`, or by `python` when the operating system is Windows. The branches below examine the extension of `serverScriptPath` inside `suspend fun connectToServer(serverScriptPath: String)`.

```kotlin
val command = buildList {
    when (serverScriptPath.substringAfterLast(".")) {
        "js" -> add("node")
        "py" -> add(if (System.getProperty("os.name").lowercase().contains("win")) "python" else "python3")
        "jar" -> addAll(listOf("java", "-jar"))
        else -> throw IllegalArgumentException("Server script must be a .js, .py or .jar file")
    }
    add(serverScriptPath)
}
```